**Trying out citations before the retrieval tool exists**

During development you may want to see cited answers from Claude before any search tool is written. Two hand-written passages in a user message are enough on the Messages API. The same approach helps when a repeated question can reuse cached results from an earlier query, when an external search service supplies the text, or when your own search infrastructure runs ahead of the request. In each situation, the method to use is top-level `search_result` content: blocks carrying `source`, `title` and text, sent directly in the user message. It isn't available in Managed Agents, which requires tool results.